A catalog manager at an outdoor clothing shop sells one T-shirt in three sizes and needs to know which identifier to use for restocking the medium.

Claude Commerce Agents (anthropics/commerce-agents) gives each product or listing record one of three shapes. A plain record has no options. A family has `options`, and its details list its variants. A variant has `option_values` (one value per option), `variant_of` (the family's id), and its own id, price and stock.

```text
{"product_id": "P-88", "title": "Trail Tee", "price": 24.0,
 "options": {"size": ["S", "M", "L"]}}
details.variants[0] = {"product_id": "V-1", "price": 24.0,
 "in_stock": true, "option_values": {"size": "S"},
 "variant_of": "P-88"}
```

Cart, price and restock writes take a plain product's id or a variant's id, so restocking the medium needs that size's variant id and not `P-88`. Pause, promotion and content edits may name the family.